**Q: I'm new to all this and mostly struggle to tell an AI what I actually want. Does the 4D Framework have a name for that skill?**

Yes, it is called Description. Within the 4D Framework for AI Fluency, Description is how you communicate effectively with AI systems. It forms half of the Description-Discernment loop, which guides effective day-to-day interactions with AI. The other half, Discernment, is critically evaluating the work that the AI produces.

If you teach, the skill is probably more familiar than it feels. Claude Academy's AI Fluency for K-12 Educators course points out that Description is very similar to the skills used in lesson planning, where you define outputs, steps and success criteria.